**Archiving a Workspace in the Claude Console**

Archiving is the action for a Claude Console Workspace that is no longer needed but whose historical data should be retained. On the Workspaces page, click the ellipsis next to the Workspace and confirm that you want to archive it. Two warnings apply: archiving a Workspace archives all API keys in that Workspace, and the action cannot be undone. The default Workspace cannot be archived.